Scrolling through a dental-supply manufacturer's list of packaged Claude workflows is slow going. The lab team labels theirs with project code words, purchasing uses initials and dates, and customer care writes whole phrases. A developer assembling a new assistant opens each folder just to learn what it is for.

Each of these is an Agent Skill, a directory with `SKILL.md` and any bundled files, identified to Claude by its name and description. Skills should follow one consistent naming convention across the whole organization, so the manufacturer agrees on a single pattern and applies it in every department.

Names such as `formatting-sales-reports`, `querying-pipeline-data` and `updating-crm-records` illustrate a shared pattern in which each name states an action and its object. The developer pairs the convention with an internal registry that records every Skill's purpose, owner and version.